Searching the web or opening a page isn't something agents can do through the built-in tools of a self-hosted Claude Managed Agents server unless an operator has enabled it. The default state is off. Once the capability is switched on, requests go through the inference provider, and session text can travel inside queries to its search service or inside URLs to the sites being read. The two tools that provide this capability are named `web_search` and `web_fetch`.